Hive inspection notes in a beekeeping logbook app are summarized by Claude, and the small team already keeps everything in one Google Cloud project. They want Terraform to manage the Claude side and aren't sure whether a new workspace must come first.

It doesn't have to. The Anthropic Terraform provider selects Claude Models on Google Cloud (Anthropic managed) with `platform = "google_cloud"`, and the workspace can be the Default Workspace. All three arguments are required, so `workspace_id` is set even in that case:

```hcl
provider "anthropic" {
  platform             = "google_cloud"
  google_cloud_project = "my-project-id"
  workspace_id         = "wrkspc_01AbCdEf23GhIj"
}
```

`google_cloud_project` names their project. If they later want another workspace, they can create it in the Claude Console, or with the `anthropic_workspace` resource in a separate configuration, and put its ID in `workspace_id`. The provider authenticates with Application Default Credentials.